Code that moves from the Claude API to Amazon Bedrock needs a different beta header on its memory store calls. Memory stores are the beta Claude Managed Agents feature for persistent agent memory, and on the Claude API their requests carry `agent-memory-2026-07-22`. Amazon Bedrock does not use that value, so it has to be swapped out. The header for memory store requests on Amazon Bedrock is:

```
managed-agents-2026-04-01
```